**Q: How do I let a team browse everything our company has shared on Explore? Claude Enterprise, custom roles.**

Turn on "Organization artifacts in Explore (beta)" in a custom role assigned to that team's group. This beta capability lets members browse artifacts shared across your organization on Explore. It depends on the Artifacts capability, so those members need Artifacts as well.

Members who lack the Explore capability aren't cut off from shared work: they can still open an artifact that someone shares with them by link. What they lose is browsing the organization's artifacts on Explore. Custom roles only affect members whose role is set to "Custom," and you manage them in Organization settings > Roles.